**Managing whiteboard projects in Zoom**

A new whiteboard project in Zoom is created with `POST /whiteboards/projects`, and `GET` on that path lists all projects. One project is addressed at `/whiteboards/projects/{projectId}`, where `GET` fetches it, `PATCH` updates its basic information and `DELETE` deletes it. Its subprojects are listed by `GET /whiteboards/projects/{projectId}/subprojects`. These calls belong to a group of 12 operations, more than any other tag in the Zoom Whiteboard API contains, which the Zoom plugin's reference labels Project.